"Test your skills" is Anthropic's best practice for the step that follows uploading a custom skill to Claude. A custom skill is one that a user creates to teach Claude a specific workflow. After the upload, the user tries the skill with a few different prompts to ensure that it works as expected. If Claude doesn't use the skill, useful checks include whether it is toggled on in the skills list and whether its description explains when it should be used.